A reviewer auditing a wildcard-only deny on Claude Platform on AWS should check two gaps. If the AWS IAM policy denies just `aws-external-anthropic:Create*`, `Update*` and `Delete*`, webhook signing secrets can still be rotated, because rotation is the action `RotateWebhookSecret`. Adding `Archive*` to those three patterns still does not stop a principal from processing environment work items, since that is the action `ProcessEnvironmentWork`. Each of these write-capable actions begins with a verb outside the denied patterns.